**Zoom GraphQL API request format**

A Zoom GraphQL API (beta) request is an HTTP POST to `https://api.zoom.us/graphql` whose JSON body contains `query` and `variables`. The JavaScript helper in the partner-built Zoom plugin, from Anthropic's knowledge-work-plugins repository, uses `fetch`, parses the JSON response, throws `errors[0].message` when `errors` is present and otherwise returns `data`. The plugin's Python helper does the same with `requests.post`.

```javascript
async function graphqlQuery(query, variables = {}) {
  const response = await fetch('https://api.zoom.us/graphql', {
    method: 'POST',
    headers: {
      'Authorization': `Bearer ${accessToken}`,
      'Content-Type': 'application/json'
    },
    body: JSON.stringify({
      query: query,
      variables: variables
    })
  });
  
  const result = await response.json();
  
  if (result.errors) {
    throw new Error(result.errors[0].message);
  }
  
  return result.data;
}
```